Answers from a museum's catalog assistant keep omitting the last objects of long collections, yet nothing in the run reports a problem. On other days a session simply ends after a curator's full exhibition archive is attached. The assistant runs on a self-hosted Claude Managed Agents server and looks up records through a custom tool that the developer built.

Two size behaviors of the self-hosted server account for this. Long text in a custom tool result is cut, and no warning is given, so the agent works from a shortened list. The tool should return only what the agent needs, such as the matching records instead of the whole collection. Separately, large documents and search results can end the session. Keep each of them small enough to fit the model's context window, for example by sending only the relevant part of the archive.